A logistics dashboard uses Claude to enter tracking numbers on carrier websites. The first version ran only the first instruction in each response, so searches were never submitted. A second version fired all instructions at once, and text was typed before the field had been clicked.

Both bugs break the contract of the browser use tool (`browser_toolset_20260801`) on the Claude API. The executor, the application code that drives the browser, has to go through every `tool_use` block in `response.content`, since a turn may hold more than one. It runs them sequentially, in the order they appear, because a later call usually relies on an earlier one: `type` follows `left_click`, and `key` follows `type`.

Such a multi-call turn is a batch action. It has the same response shape as parallel tool use, but the blocks run in order instead of concurrently.